A procurement lead at a media company gets a request from two departments to buy Glean, the context platform for enterprise AI powered by Claude. His company already has a commitment with Anthropic, and he asks whether the purchase needs separate budget or can count against what is already agreed.

Glean is available through the Claude Marketplace. Its listing states: "If you have an existing Anthropic commitment, you can apply it here." His company meets that condition, so it can apply its commitment to the Glean purchase. To proceed, he can use the "Request to buy" option on the Glean listing, which also invites organizations to contact the team to find the right path for them.